**Checklist for replacing the reference MCP server in commerce-agents**

In the anthropics/commerce-agents repository, `merchant-agent/managed-agents/merchant-mcp-server/` is the reference MCP server for the merchant agent on the Managed Agents API (beta). It is built over a `MerchantBackend`, and it is the part that a deployment replaces. Check these points when swapping it or changing its configuration.

**Can the platform reach it?** Running `python merchant-agent/managed-agents/merchant-mcp-server/merchant_mcp_server.py` serves `127.0.0.1:8201/mcp`. An HTTPS tunnel or your gateway has to sit in front of that address.

**Does the environment allow the host?** The quick start creates a `cloud` environment at `/v1/environments` with limited networking, so MCP servers must be allowed and the host listed:

```json
{"name": "back-office",
  "config": {"type": "cloud", "networking": {"type": "limited", "allow_mcp_servers": true,
             "allowed_hosts": ["<YOUR_HOST>"]}}}
```

The call sends `anthropic-version: 2023-06-01` and `anthropic-beta: managed-agents-2026-04-01`.

**Did you add a tool?** The MCP toolset denies by default. A new server tool stays unusable until it is enabled in the manifest. In the shipped permissions, reads, the `stage_*` tools and `discard_change` run without confirmation, while `apply_change` and `save_memory` are `always_ask`, meaning they pause for an answer.

**Are you passing your own config?** On Managed Agents, approval happens at the platform's pause on `apply_change`. The server's `default_config` therefore sets `require_host_approval=False`. Any config handed to `build_server` needs the same setting, because otherwise each apply is held. The provenance and guardrail checks do not depend on this flag and run on every stage and every apply.